An operations lead at a law firm maintains the shared stock of staff profiles and reusable slides. A partner asks her whether Claude has any named tools for pulling that material into a deck, and she wants a precise answer.

She can point to the auxi plugin in the Claude marketplace, which lets Claude work in an open PowerPoint presentation through the auxi add-in. Its listed tools include `get_asset_folders`, `get_bio_filters`, `get_tombstone_filters`, `insert_asset` and `insert_bios`, along with `executive_summary` and `find_features`. She should tell the partner the conditions too. Inserting bios, tombstones and library slides requires an admin to have set up the organization's content library in auxi. The plugin also requires an active auxi license and PowerPoint with the add-in installed, running and signed in, with a presentation open.